Short question from someone in a hurry: "Advisor tool, Go. Give me two model IDs that go together so I can stop guessing."

Use `claude-sonnet-5-6` as the executor and `claude-opus-5-6` as the advisor, which is the pairing in the Go SDK example for the advisor tool (beta) on the Claude API. The executor is the request's top-level model, and the advisor is named inside the tool. These are the relevant fields of `anthropic.BetaMessageNewParams`:

```go
Model: "claude-sonnet-5-6", // executor
Tools: []anthropic.BetaToolUnionParam{
    {OfAdvisorTool20260301: &anthropic.BetaAdvisorTool20260301Param{
        Model: "claude-opus-5-6", // advisor
    }},
},
```

If you change either ID later, keep the rule in view: the advisor model must be >= the executor model, and a request with an invalid pair returns 400.